Pointing Claude at an image or a document by its URL is not possible on the Google-operated Claude service in Agent Platform. Referring to content through the Files API is ruled out there as well. These two gaps make up the unsupported "input sources" category for Claude Models on Google Cloud (Google managed). A developer whose application passes document links to the model, for example, has to change how those documents are supplied before using that offering.